The Anthropic Terraform provider (beta) applies a first configuration in five commands: sign in, export the organization ID, then initialize, plan and apply.

```bash
ant auth login
export TF_VAR_organization_id="00000000-0000-0000-0000-000000000000"

terraform init
terraform plan
terraform apply
```

Replace the zeros with your own organization ID, which fills the configuration's `organization_id` variable. The ID is shown on the Organization settings page in the Claude Console and in the output of `ant auth status`.